**Getting more queries to match a tool**

Matching more of an agent's search queries comes down partly to using specific keywords when you describe a tool. Compare "Query Slack" with "Search Slack messages by keyword, channel, or date range": the second version names concrete terms and matches more queries than the generic first one. This matters in the Claude Agent SDK because tool search, which loads deferred tool definitions only when the agent looks for them, compares queries with each tool's description and name.